**1920x1080 and coordinate handling in the claude-quickstarts browser demo**

Fixed dimensions of 1920x1080, combined with empirical coordinate correction, are what the browser tool in Anthropic's browser-use-demo uses. The recommended approach is a different one, client-side downscaling, described under "Handle coordinate scaling" in the computer use documentation. To make this clear to readers of the code in anthropics/claude-quickstarts, a comment stating both points was added on 1/18/26 to the `options` property of `browser_use_demo/tools/browser.py`.